As an `action` value on Security posture attestation activities, `lapsed` reports a mismatch. The check result, or the security control's current value, differs from the one that the attestation was saved against, and the attestation ended automatically. The Activity Feed of Anthropic's Compliance API can record this even when every setting stayed as it was. A control's current value can change on its own, for example when Anthropic rewords it, so `lapsed` is not proof of a setting change.